**For `slack_channel_id` on `anthropic_beta_claude_tag_bundle_target`, I just paste in Slack's own `channel_id`, right?**

No. In the Anthropic Terraform provider, that argument takes the channel object's `id`, not Slack's `channel_id`. The value you want starts with `slch_`, as in `slch_01SvpyRQK3nN6eH9uhRA7n1q`, so the prefix is a quick way to check that you picked the right identifier.

`slack_channel_id` is an optional String that identifies the Slack channel to attach the Bundle to. It cannot be updated in place. If you change it to point at another channel, Terraform destroys the `anthropic_beta_claude_tag_bundle_target` resource and re-creates it.